**What can be edited on an existing credential**

Replacing a stored secret or relabeling a credential works as an in-place update in a Claude Managed Agents vault (beta): secret values and `display_name` are editable. An environment-variable credential also accepts a new `injection_location`, the setting for where in an outbound request the secret goes. Four fields stay fixed after creation, namely `secret_name`, `mcp_server_url`, `client_id` and `token_endpoint`.